After twelve years in accounting, Lena has opened a pottery studio, and Claude still frames its answers around audits and quarterly closes. She wants a clean slate. Reset memory provides one by permanently deleting all of Claude's memories, the context it has saved from her chats, including project memories.

She opens Settings > Your Claude (or Settings > Memory in the older Settings layout), clicks the **Generate memory from chats** toggle, selects the reset option, and clicks "Reset memory." That step cannot be undone. When she re-enables memory, she starts from scratch and Claude won't have its previous memory. If any project holds memory she still wants, the other choice on that toggle, Pause memory, keeps existing memory while stopping Claude from using it.